**Q: Experienced with OIDC, new to Anthropic. Give me the exact semantics for how a federation rule is matched against a JWT.**

A Claude Workload Identity Federation rule compares these settings with the token:

- **`audience`**: the `aud` claim must contain it as an exact match. If `aud` is an array, one element has to match exactly.
- **`claims`**: every key in the map is compared with the top-level JWT claim of the same name.
- **`subject_prefix`**: it is compared with `sub`, and case matters. A trailing `*` makes it a prefix match, and any other value must match exactly.

For example, `batch-*` matches a `sub` of `batch-nightly`, while `batch-` and `Batch-*` do not. A failed subject check appears as `match_subject_prefix` in the Claude Console's authentication history.